Weekly deployments using the tool suit a developer tool; weekly engaged reading/viewing time suits a content platform; weekly active users completing the core workflow suit a SaaS platform; weekly transactions completed suit a marketplace; and weekly active teams with 3+ members contributing suit a collaboration tool. Each of the five illustrates a North Star metric, the one figure best capturing the value users receive, and the list appears in metrics-review, a skill in Anthropic's Product Management plugin.